An operations director signed off a fix for leaking housings last year, and the leaks are back. She asks where a fresh investigation should begin. The root-cause-capa skill in Anthropic's Claude for Manufacturing plugin points to the recurrence finding on the NCR (nonconformance report), and calls this value the highest-signal input available for recurrence:

```
recurrence_prior_capa_failed
```

The value says that a previous investigation reached a conclusion, somebody implemented a fix, and the problem came back anyway. That leaves two explanations: either the earlier root cause was wrong, or the corrective action never really happened. The skill says both are worth stating. It also says that the earlier 8D, the write-up of that previous investigation, is worth reading before proposing a new one.